`client.Beta.Organization.Invites` is the beta service in the Anthropic Go SDK (anthropic-sdk-go) that handles organization invites. It exposes four methods, and each one sends its request to a path under `/v1/organizations/invites`:

- `New`: POST /v1/organizations/invites
- `Get`: GET /v1/organizations/invites/{invite_id}
- `List`: GET /v1/organizations/invites
- `Delete`: DELETE /v1/organizations/invites/{invite_id}

`New` and `List` use the collection path, while `Get` and `Delete` address a single invite by its ID. Every method takes a `context.Context` as its first argument and returns an `error` as its second result.